**A name clash between two admin-defined MCP server lists in Claude Code**

When an organization defines MCP servers for Claude Code in two administrator-controlled places, users receive both groups. One place is the `managedMcpServers` key in managed settings, read by v2.1.259 and later, and the other is the file that takes exclusive control of MCP. Should a server named `records`, for example, appear in each, Claude Code uses the file's definition. That higher-priority file is `managed-mcp.json`.